A QA engineer tests how a warehouse inventory MCP server notifies subscribed clients about stock changes. Her MCP Inspector run with `--load-subscribe` reports missed notifications, and she wonders whether they were lost or were still on their way when the run ended.

Once such a run finishes, the Inspector gives subscribers `--load-subscribe-wait` seconds to catch up, `2` by default. Anything that hasn't arrived by then counts as missed. Raising the value gives late notifications more time:

```bash
mcp-inspector --cli https://example.com/mcp --method tools/call --load \
  --load-subscribe stock://live --load-subscribers 50 \
  --load-duration 30 --load-subscribe-wait 10
```

The results appear in the summary's `fanout` block. It reports `updates` (the number expected per subscriber), `delivered`, `missed`, `sessionsMissed`, `unexpected` and `deliveryMs`, along with two setup costs, `connectMs` and `subscribeMs`. Comparing `missed` across the two waits helps her separate late arrivals from absent ones.